Update Google-Managed Data Controls, a beta Claude API endpoint for a user profile's key and bucket settings on Google Cloud's Agent Platform, is called in its example curl request with four headers:

```bash
-H 'Content-Type: application/json' \
-H 'anthropic-version: 2026-10-21' \
-H 'anthropic-beta: user-profiles-2026-09-04,google-managed-data-controls-2026-09-01' \
-H "Authorization: Bearer $ANTHROPIC_API_KEY"
```

The `anthropic-beta` header carries two comma-separated values, and the API key is passed as a bearer token. The endpoint additionally accepts `anthropic-workspace-id`, an optional string header that the example does not send.